**Q: I don't get the geometry. Why would a stair-shaped path land on the cheapest acceptable Claude configuration?**

Picture Claude model tiers as rows, strongest at the top, and effort levels as columns, highest at the right. Quality rises, weakly, as you go up or right. Now fix a quality floor in advance, a minimum eval score registered before any runs. The cells that clear it bunch into an upper-right region. Cost grows with effort inside each row, so the cheapest cell in that region lies near its lower-left boundary. A monotone walk from the top-left corner traces that boundary, and the path looks like stairs. "Weakly" deserves attention: quality along the effort axis is only loosely ordered, so the walk does not rely on it.